**Can I run the ready-made sandbox worker from the `ant` CLI against Claude on Google Cloud?**

*We want self-hosted sandboxes for Claude Managed Agents through Claude Models on Google Cloud (Anthropic managed). If the CLI worker won't do, I could switch to the Python SDK's.*

Switching won't help. The pre-built self-hosted sandbox workers in the `ant` CLI and in the Python, TypeScript, and Go SDKs all lack support for Claude Models on Google Cloud (Anthropic managed).

Self-hosted sandboxes (beta) are still available on this offering, provided you supply the worker. Implement your own worker that calls the Environments Work endpoints directly. It also needs the IAM roles and permissions required for environments, so check the IAM permissions for environments when you grant your worker its access.